**Two Ways to Speak to Claude: Dictation and Voice Mode**

The Claude apps accept speech in two forms, and they serve different purposes.

Dictation is typing with your voice. What you say is turned into text in the message box, and Claude answers in writing, as it does for a typed message. The keyboard is the only thing replaced; the conversation otherwise works as it always has. Dictation understands many languages and is offered on the web, on mobile and in the desktop app.

Voice mode is a spoken conversation. You talk, Claude talks back, and the keyboard is never needed. If Claude is heading somewhere you did not intend, you can cut in while it is mid-sentence. A follow-up question can be asked the moment it comes to mind, as it would be with a person. Every plan includes voice mode. It is built first for phones running iOS or Android, and it is also available on the web and in the desktop app. Two parts of it are limited to paid plans: the more capable models and the connections to your tools.

One question separates the two features: do you already know what you want to say or do? If so, dictation gets the words down. If you are still figuring something out, or you want to practice, voice mode is the better fit. A second test looks at the result you want back. Text that you can read and reuse points to dictation, and a conversation points to voice mode.